**An approval succeeds, then the exchange reports a link conflict**

Approval and code exchange are separate moments in Claude Platform OAuth (beta), and links can change in the gap. If the user profile or the customer's organization becomes linked some other way after the person approves but before your back end exchanges the authorization code, the token endpoint answers with `user_profile_already_linked`. Your redirect URI can receive that same code. There it says that the organization is tied to your app through another user profile, or that the profile is tied to your app through another organization.